Every request that a product sends to the Claude API arrives under the organization that runs the product, whichever customer caused it. An accounting firm, a freelance writer and the developer's own staff all appear under that same organization. Claude Platform lets Anthropic tell these senders apart, whether the customer is an individual or a business, through a user profile for each end customer.